**Q: The `url` in a `compliance_api_accessed` record doesn't match what my script sent. The file ID turned into something starting with `claude_gen_file_redacted`. Bug?**

That is expected. This activity, logged for each Compliance API request, stores the full requested URL in `url`, including any query string. The exception is a generated file's ID, which is replaced with this form:

```
claude_gen_file_redacted.{chat ID}.{hash}
```

The hash is the hex SHA-256 of the whole `claude_gen_file_` ID, so hashing the complete ID your script sent gives a value to compare against it. Handle shorter forms too: the hash, or both the chat ID and the hash, are left out when they cannot be read from the ID that was sent.